**What Resumable Messages adds to the Claude Messages API**

Resumable Messages is an optional feature of the Claude Messages API, currently in beta under the header `resumption-2026-10-08`. When a request enables it, a response can pause, with or without streaming, and the developer can resume the paused turn. Pauses of this kind occur at `max_tokens` or at the server timeout.

One turn is therefore no longer always one request. The first request may return the blocks that completed, in `content`, together with a token, and a resuming request picks the turn up from there. The token arrives in `stop_details.resumption`:

```json
{"type": "available", "token": "..."}
```

Two practical questions follow from a turn that spans requests. The first is cost. Resumable Messages has pricing guidance of its own, which explains how the requests of a turn are billed, and that is where a cost estimate for a resumed turn should start.

The second is what stays valid from one request to the next. The feature has request rules and limits on four subjects: which fields can change between a turn's requests, how long the token lives, how large it is, and which stops return no token.

The beta supports `claude-fable-5-2`, `claude-mythos-5-2`, `claude-fable-5-1`, `claude-mythos-5-1`, `claude-fable-5`, `claude-mythos-5`, `claude-opus-5-6`, `claude-opus-5-5`, `claude-opus-5`, `claude-sonnet-5-6`, `claude-sonnet-5-5`, `claude-sonnet-5`, `claude-haiku-5-5` and `claude-opus-4-8`. It is offered on the Claude API, Amazon Bedrock, Claude Platform on AWS, Claude Models on Google Cloud (both Anthropic managed and Google managed) and Microsoft Foundry. On Amazon Bedrock it is not available in AWS GovCloud, and on `bedrock-runtime` it works through InvokeModel only, not Converse.